Creating a content studio for a particular person involves two things in TechWolf's Content Studio plugin: the plugin template is copied, and the copy is fitted to the person's voice, themes and content types by means of interactive discovery. On the Claude plugin marketplace, the skill listed for this work is `setup-content-studio`.